A freelance developer building an inventory tool on a Windows laptop notices that Claude Code cannot locate files he names with `@`, and its searches miss files he knows exist. The Linux and macOS install commands he found are no use to him.

Claude Code includes a bundled `ripgrep` binary, and when the Search tool or `@file` mentions aren't finding files, that binary may not be running on the system. On Windows, he installs a system copy from PowerShell with `winget`:

```powershell
winget install BurntSushi.ripgrep.MSVC
```

The package identifier is `BurntSushi.ripgrep.MSVC`. After the install, he sets `USE_BUILTIN_RIPGREP` to `0`, in his shell environment or in the `env` block of `settings.json`, so Claude Code switches to the newly installed `ripgrep`.